A summer camp director has forty campers listed in a spreadsheet and needs one waiver prepared for each. Filling them by hand would take the afternoon, and he fears leaving a mandatory blank empty.

PDF Tools, a Claude marketplace plugin for Claude Desktop and other local MCP hosts, can bulk fill many PDFs from CSV data, CSV being the comma-separated format that holds spreadsheet rows. Its tool list includes `bulk_fill_from_csv` for that job. The plugin can also validate required fields before submission, and its tools include `validate_pdf`, so the director can have the waivers checked before they go out.

The data can travel the other way too. PDF Tools extracts structured data to CSV, with the tool `extract_to_csv`, which helps when he wants information from PDFs back in a table.